An escape-room hint system in C# does two things with each block of Claude's reply: it branches when the block is a tool call, and it writes the block's kind to a log as plain text. With v12 of the Anthropic C# SDK, one string served both jobs. In v13, the release for API version `2026-10-21`, a union's `Type` (such as `ContentBlock.Type`) is an `ApiEnum<string, T>` with a method for each job.

For branching, `Value()` returns the enum member:

```csharp
// v12
if (block.Type.GetString() == "tool_use") { }

// v13
if (block.Type.Value() == ContentBlockType.ToolUse) { }
```

For the log line, `block.Type.Raw()` returns the string. It suits logging because it also returns a type string that this version of the SDK has no enum member for.